**Prompts in an MCP server**

A prompt, in the open standard MCP, is a pre-built, high-quality instruction that an MCP server defines for its clients. It resembles a carefully crafted template: the server author writes the wording ahead of time, and a client can use it instead of composing its own prompt from scratch. A server that handles documents, for example, can offer a prompt named "format" that contains ready-made instructions for rewriting a document in Markdown.